**Default values for Claude Tag match fields**

`ports`, `methods` and `path_patterns` get defaults when left out of `match` while adding a domain entry to a Bundle through the Claude Tag API (beta, Claude Enterprise only). The defaults depend on whether the entry allows or blocks requests:

| Field | Allow entry | Block entry |
| --- | --- | --- |
| `ports` | `443` | Every port |
| `methods` | `GET`, `HEAD`, `OPTIONS` | Every method |
| `path_patterns` | Every path | Every path |

`hosts` has no default, since both kinds of entry require it.